**Q: mcpdo refuses to run and complains that a socket path is too long. Where does that path come from?**

It comes from the daemon directory, where the MCP Inspector v2 background daemon `mcpdod` places its Unix socket. mcpdo picks that directory in this order:

1. `MCP_INSPECTOR_DAEMON_DIR`
2. `MCP_STORAGE_DIR`
3. `~/.mcp-inspector`

Each platform limits how long a socket path can be: about 104 bytes on macOS and 108 on Linux. A path over that limit is refused up front, and the error names the variable you need to shorten. Point that variable at a shorter directory and run the command again. Because `MCP_INSPECTOR_DAEMON_DIR` is checked first, its value wins whenever both variables are set.